Amazon Bedrock and Claude Models on Google Cloud (Google managed) separate zero data retention (ZDR) traffic at the level of accounts and projects. A platform offering ZDR on Covered Models under Legacy ZDR uses a separate AWS account or Google Cloud project for each traffic group (eligible customers, all other customers, and internal usage) and sends the IDs to its Anthropic account team. The platform contacts that team before accepting the terms and waits for confirmation that ZDR is on before moving eligible traffic.